**What an Azure customer returns for an EFS key, and how they tag it**

A vault URI, a key name and a tenant ID are what a platform collects from a customer who holds their Enterprise Frontier Safeguards (EFS) key in Azure Key Vault, for use on Claude Platform. Before sending them, the customer records their user profile ID during setup without changing its case; the lowercase rule belongs to Google Cloud KMS. The ID accompanies the organization tag, as the value of a second tag called `anthropic-efs-user-profile`.